The `routes` map in the MCP Gateway config is where an existing MCP Tunnel (private beta) gains another MCP server. Add a route, apply the change with `helm upgrade` on Kubernetes or `docker compose restart mcp-gateway` on Docker Compose, and register the new hostname in Claude. Neither the certificate nor cloudflared, Cloudflare's tunnel agent, needs a change, because the wildcard certificate covers all subdomains.

```yaml
routes:
  docs: http://docs-mcp.internal:8080
  search: http://search-mcp.internal:8080
```